**Q: If someone pastes my Claude profile link into another app, what shows in the preview? I assume it vanishes once I go private again.**

It may not vanish. Other apps may keep the preview after you change your Claude profile or make it private. When someone shares a link to your public profile, the preview can show your name, username, view and artifact counts, and up to two of your artifacts. It can show an avatar you chose, but it doesn't show a photo you uploaded. Claude profiles are in beta on Ultra plans, and making one public requires a Pro, Max, or Ultra plan and isn't available in all regions.